**Filtering `content` by `type` in Python (Claude API with thinking)**

`type` on each content block is what parsing code should test when a Claude API response may include thinking. The answer lives in blocks whose type is `text`. A response that includes thinking opens with a `thinking` block, which has no `text` field, so reading `content[0]` for the answer fails.

```python
answer = "".join(
    block.text for block in response.content if block.type == "text"
)
```